**One query across terminal, Desktop and Cowork usage**

A single telemetry query can span Claude Code in the terminal, Claude Desktop and Cowork when those sessions sign in through the Claude apps gateway. The gateway server must run Claude Code v2.1.265 or later. Querying by team membership has a further condition: every developer's machine needs Claude Desktop 1.24012 or later. Desktop and Cowork exports then include, next to `enduser.id`, the person's email address and a comma-separated list of identity provider groups. The attributes to filter on are `user.email` for the address and `user.groups` for the groups.